One afternoon at a wedding and events company, a planner works in the claude.ai project for a gala, asks a quick seating question in a separate chat, and then opens a Cowork session for vendor schedules. The developer building per-event cost summaries needs to know where each piece of that spending lands.

Chat and session tags cover the work that isn't in a claude.ai project: chats, Claude Code sessions and Cowork sessions. In a Usage and Cost Analytics API report that includes these tags, the location of the work decides the value. Usage in a project counts toward the project's value. Usage outside a project counts toward the value on its own chat or session.

The gala project's usage therefore follows the project's tag, while the seating chat and the Cowork session follow the values set on them. These reports are in beta for eligible Claude Enterprise organizations.